# Case study: a release-management agent with listed specialists

An engineering team builds a release manager on Claude Managed Agents (beta, header `managed-agents-2026-04-01`) through the Claude API. It needs a changelog writer and a test-failure analyst, each with a dedicated system prompt and tools, and it often has a second question for the analyst after reading a report. Both needs point to subagents, the agents to which a session's agent delegates tasks directly.

The team starts from the smallest configuration:

```json
{
  "multiagent": { "type": "multiagent_20261001" }
}
```

This turns on `subagents` and also `workflows`, the programs an agent writes to run many agents in the background. Both have `inline_agents` enabled, the setting for agents that the agent or a workflow defines itself. Amazon Bedrock would not accept this type, because it takes only `coordinator`.

Since the defaults are broad, the team makes two decisions that belong to the developer: which mechanisms stay available, and whether to limit the agent to listed agents. They list their two specialists in `subagents.predefined_agents`. The release manager still determines when to delegate, so its system prompt spells out when a workflow run is appropriate.

In operation, each specialist works in its own session thread, which the team lists and streams. After a report, the release manager decides what happens next, and it can message the analyst again because the thread stays available until the team archives it.

Two limits enter the design. Delegation is one level deep, so the analyst cannot delegate further. A session allows at most 25 child threads at a time, counting idle ones, while advisor threads and workflow run threads are excluded.